`api_key` in Python and `apiKey` in TypeScript are the `AnthropicBedrock` constructor options that accept an Amazon Bedrock bearer token, which replaces AWS credentials for Claude calls to the `bedrock-runtime` endpoint. The region is set next to the token, as `aws_region` or `awsRegion`.

```python
from anthropic import AnthropicBedrock

client = AnthropicBedrock(
    api_key="your-bearer-token",
    aws_region="us-west-2",
)
```

```typescript
import AnthropicBedrock from "@anthropic-ai/bedrock-sdk";

const client = new AnthropicBedrock({
  apiKey: "your-bearer-token",
  awsRegion: "us-west-2"
});
```

Python imports the class from `anthropic`, while TypeScript gets it from `@anthropic-ai/bedrock-sdk`.